**Turn-2 nudge on two kinds of workload**

The mid-conversation nudge, a user message urging an executor model to call Claude's beta advisor tool, produced contrasting outcomes when Anthropic tested it at turn 2:

- **First advisor call normally at turn 7 or later:** the nudge correlated with task performance lower by 3 to 4 percentage points.
- **Browse workload with an 86 percent baseline call rate:** advisor use went up, and task performance did not suffer.

The drop was reported as a correlation. Measure when your own executor first calls its advisor model before deciding on a nudge turn.